**Jobber plugin for Claude**

Jobber is a plugin listed in the Claude marketplace, at claude.com/marketplace/plugins/jobber. Its listing describes it as a way to bring a user's Jobber business context into Claude, meaning information from the account such as clients, quotes, jobs, invoices, payments, and the schedule. The tagline on the page reads "Get answers and take action with context from your Jobber account." The page also carries an "Add to Claude" link.